# Choosing a model when effort must vary during a conversation

Suppose a product needs `high` effort for planning turns and `low` effort for short follow-ups in the same long conversation. There are two ways to switch: edit the top-level `output_config.effort` value between requests, or use per-message effort, a beta feature that sets the level through an empty `system` message. Per-message effort is the preferred one. It leaves all earlier content unchanged, so the cached prefix still matches, whereas a top-level change can invalidate all or part of the prompt cache. Using it constrains the choice of model and platform.

**Models.** Ten models support per-message effort:

| Family | Model IDs |
| --- | --- |
| Fable | `claude-fable-5-2`, `claude-fable-5-1` |
| Mythos | `claude-mythos-5-2`, `claude-mythos-5-1` |
| Opus | `claude-opus-5-6`, `claude-opus-5-5`, `claude-opus-5` |
| Sonnet | `claude-sonnet-5-6`, `claude-sonnet-5-5` |
| Haiku | `claude-haiku-5-5` |

**Platforms.** The feature is in beta on the Claude API, Amazon Bedrock (including `bedrock-runtime`), Claude Platform on AWS, both the Anthropic managed and Google managed versions of Claude Models on Google Cloud, and Microsoft Foundry. Not every platform offers all ten models. The Claude API does, while Microsoft Foundry (hosted on Azure) supports five: Claude Opus 5.5, Claude Opus 5, Claude Sonnet 5.6, Claude Sonnet 5.5 and Claude Haiku 5.5.

**A wrong choice.** Sending the effort message to a model without support, such as Claude Fable 5, produces a 400 error: `output_config.effort requires a model that supports per-turn effort; this model does not`. The text differs on Amazon Bedrock, where those models and Claude Opus 5 return `Extra inputs are not permitted`.